At the outset, none of the eight library tools in the Claude Cookbook's embedding-based tool search recipe (November 24, 2025; Python; model `claude-sonnet-5-5`) is handed to Claude. Weather tools like `get_forecast` and finance tools like `get_market_news` become available only after they are discovered. The one tool supplied initially, and the route to all the others, is the search meta-tool `tool_search`.